The night before a demo, the founder of a language exchange startup joins his own test session and no picture appears. His code displays participants by calling `renderVideo()`, and he can't tell whether that call is the right one.

His app runs on the Zoom Video SDK for Web, the JavaScript library for building custom video sessions in a browser. The guidance in the video-sdk/web skill, part of the partner-built Zoom plugin in `anthropics/knowledge-work-plugins`, is direct: "Use attachVideo(), NOT renderVideo()". The skill repeats the advice in its list of common troubles, where the entry for video not showing tells the developer to use `attachVideo` in place of `renderVideo`.

He should therefore switch his display code to `attachVideo()`, following the patterns in the skill's `examples/video-rendering.md`. The skill's path for building a video app follows that file with `examples/event-handling.md`, which covers listening for video events.